**Reading the unfinished input of a tool call**

The input so far of an incomplete tool call in the Claude beta Messages API is a string that may be empty or may not be valid JSON, so parsing it can fail. That string sits in `partial_json`. Beside it are `name`, `tool_use_id`, `toolset_name` (a string or null) and an optional `caller`, which reports whether the model made the call directly or a server tool made it on the model's behalf. A block of this shape has the type `"incomplete_tool_use"` and is a `BetaIncompleteToolUseBlock`. The values below are illustrative:

```json
{
  "type": "incomplete_tool_use",
  "name": "close_tab",
  "partial_json": "{\"tab_id\": \"",
  "tool_use_id": "example_id",
  "toolset_name": "browser"
}
```